**`~/.claude/.credentials.json`**

`~/.claude/.credentials.json` is the file where Claude Code keeps the claude.ai OAuth token after `claude auth login` on Linux and Windows. On macOS the token normally goes to the OS keychain instead. The exception is a macOS host whose Keychain can't be written, which is typical in an SSH session where the login Keychain stays locked. In that case Claude Code falls back to `~/.claude/.credentials.json` on the Mac as well.